**Troubleshooting: Claude lost information after old tool results were cleared**

*Symptom.* An agent on the Claude API uses the memory tool together with tool result clearing, the `clear_tool_uses_20250919` strategy of context editing (beta, header `context-management-2025-06-27`). Partway through a long run, Claude no longer has a detail that an earlier tool call returned, and the detail is not in its memory files.

*Check the model first.* Normally Claude gets two nudges to write to memory: the memory tool instructs it to record progress along the way, and the API adds a warning as the context approaches the point where clearing begins. Claude Opus 5.6 and Claude Sonnet 5.6 do not receive the API's warning. On those two models, run tests that cross the clearing threshold and confirm that the needed information is saved in time.

*Protect the tool whose output matters.* Add the tool's name to `exclude_tools`, a configuration option of the clearing strategy that takes a list of tool names. The spelling varies by SDK language:

| SDK | Option name |
| --- | --- |
| Java, PHP | `excludeTools` |
| C#, Go | `ExcludeTools` |

In Python, protecting a tool named `web_search` looks like this:

```python
context_management={
    "edits": [
        {
            "type": "clear_tool_uses_20250919",
            "exclude_tools": ["web_search"],
        }
    ]
}
```

*Know the cost of the fix.* Results from an excluded tool are never cleared, which also means they go on occupying context for the rest of the conversation. A tool that returns large outputs many times will therefore keep all of that content in the prompt once it is excluded.